**Named configuration items in an MCP toolset**

Besides one default configuration, the MCP toolset of a Claude Managed Agents agent has a list of configuration items that each carry a name. An item reports a String `name`, a Boolean `enabled` and a `permission_policy`, which is the permission policy for tool execution. These values are available for reading only.

```
tools.mcp_toolset.configs.name
tools.mcp_toolset.configs.enabled
tools.mcp_toolset.configs.permission_policy
```

The list is called `configs` and is found at `tools.mcp_toolset.configs` in the `anthropic_beta_agent` data source of the public beta Anthropic Terraform provider.